A customer's real name, order number or address does not belong in an eval task file or trace, and a sandbox would not contain those records in the first place. So when Claude turns a real request into a task, it rewrites the request onto test accounts and test records first. The rule is part of the Baseline step in Anthropic's single-agent-loop-kit, which still rates real transcripts as the best material for tasks and replayable production events as the best material for realistic state.